One property at a time is not the only way to inspect raw data from the Claude API in Go. With the Anthropic Go SDK, the entire response is available as a single JSON string, taken from the response struct after the call returns. The method that supplies it is `RawJSON()`.

```go
message, err := client.Messages.New(context.TODO(), anthropic.MessageNewParams{
	Model:     anthropic.ModelClaudeOpus5_6,
	MaxTokens: 1024,
	Messages: []anthropic.MessageParam{
		anthropic.NewUserMessage(anthropic.NewTextBlock("Define a monoid.")),
	},
})
if err != nil {
	panic(err)
}
fmt.Println(message.RawJSON())
```